On Claude Managed Agents memory store endpoints, `agent-memory-2026-07-22` was introduced on July 2, 2026 as a replacement for the `managed-agents-2026-04-01` beta header. The two are not sent together: a request carrying both returns a `400` error. The same announcement said that on July 22, 2026 the older header would adopt the new header's behavior for listing memories with `GET /v1/memory_stores/{memory_store_id}/memories`.